**What the Claude Office add-in manifest holds**

The manifest of an Office add-in, including the Claude Office add-in, is a "pointer, not a container", in the words of Anthropic's `claude-for-msft-365-install` plugin. It holds an `<Id>`, a `<Version>` and a `<SourceLocation>` URL, and no data. Office reads the manifest and opens that URL in an embedded browser, which is WKWebView on macOS and WebView2 on Windows. That browser gives IndexedDB, its in-browser database storage, to the page's origin, meaning `scheme://host:port`, exactly as Chrome or Safari would.